Most of Ingrid's Claude Code runners live in one Kubernetes cluster, but a few run on machines outside it. She wants a starting layout and needs to know whether one address can serve both groups.

Anthropic's example deployment of the self-hosted Agent Proxy (public beta), which runners register through, is built for runners in the same cluster. It uses its own `agent-proxy` namespace, a ServiceAccount with `automountServiceAccountToken: false`, and a `ClusterIP` Service on port 8443:

```yaml
apiVersion: v1
kind: ServiceAccount
metadata:
  name: agent-proxy
  namespace: agent-proxy
automountServiceAccountToken: false
---
apiVersion: v1
kind: Service
metadata:
  name: agent-proxy
  namespace: agent-proxy
spec:
  type: ClusterIP
  publishNotReadyAddresses: true
  selector:
    app: agent-proxy
  ports:
    - port: 8443
```

Runners outside the cluster need an internal load balancer in place of the `ClusterIP` Service, so Ingrid makes that swap. The `publishNotReadyAddresses: true` line suits one replica probed with `/readyz`; she omits it for several.